**Decision guide: should a Claude Files API upload have an expiry?**

Every file sent to the Claude Files API either lives until you delete it or, when you give it an expiry, until that time comes. The choice is made at upload, through the `expires_in_seconds` parameter, and an expiry cannot be altered afterward.

**Set an expiry when the period of use is known.** The value is a whole number of seconds measured from the moment of upload. The shortest allowed is 3,600 (1 hour) and the longest is 7,776,000 (90 days). With the Anthropic Python SDK (0.124.0 or later, no beta header), a one-day file looks like this:

```python
import anthropic
from pathlib import Path

client = anthropic.Anthropic()

temporary = client.files.upload(
    file=Path("report.pdf"),
    expires_in_seconds=86400,
)
print(f"Expires at: {temporary.expires_at}")
```

**Omit it when requests will keep using the file.** A Messages API request that references an expired file fails. Because the deadline is fixed, pick a duration that covers the last request you expect to make. For a reference document needed for more than 90 days from one upload, no permitted value is long enough, so leave the parameter off and delete the file when you are finished with it.

**Do not choose expiry as proof of deletion.** Expiry is not a guaranteed-deletion control. Before depending on it for data handling, read the File expiration discussion at `https://platform.claude.com/docs/en/build-with-claude/files.md`.

| Situation | Choice |
|---|---|
| File needed between 1 hour and 90 days | Set `expires_in_seconds` |
| File needed with no known end date | Omit it and delete later |
| Deletion must be guaranteed | Do not assume expiry provides this |